**Q: We run all our dev tooling through Docker Compose. What does a service for the MCP Inspector look like, with persistent data and the encryption key?**

Declare a volume for the data and a Compose secret for the key:

```yaml
services:
  inspector:
    image: ghcr.io/modelcontextprotocol/inspector
    ports: ["127.0.0.1:6274:6274"]
    volumes: ["mcp-inspector-data:/home/node/.mcp-inspector"]
    environment:
      MCP_INSPECTOR_SECRET_KEY_FILE: /run/secrets/mcp_inspector_secret_key
    secrets: [mcp_inspector_secret_key]
secrets:
  mcp_inspector_secret_key:
    file: ${HOME}/.config/mcp-inspector/secret-key
volumes:
  mcp-inspector-data:
```

The top-level `mcp-inspector-data` volume keeps the MCP Inspector's server list, OAuth state and secrets. The top-level secret `mcp_inspector_secret_key` points at the key file on your host, and the environment variable gives its path inside the container. Without Swarm, the secret is a bind mount that keeps the host file's owner and mode, so the `0600` key file must be owned by uid `1000`.